Nine departments at an architecture firm are due to get tailored Claude access, and Ingrid worries that a single mistake in her setup could disrupt all of them on the same morning.

Anthropic recommends migrating Claude Enterprise members to the "Custom" role in stages. The advice applies to both migration paths: group mappings, for organizations that already enabled them, and the bulk assignment tool, for everyone else.

Ingrid starts with a pilot group of one team or department. After migrating it, she verifies that its members have the feature access their group and role assignments should give them. To spot-check, she opens the "⋮" menu on a member's row in Organization settings > Members and selects "View effective role." If something is wrong, she switches the affected members back to their previous role while she adjusts. Once the setup is confirmed to work, she expands to more members.